**One pattern or a whole category in K–2 phonics**

Thirty to 40 minutes is the length for introducing a single phonics pattern to K–2 students. A magic-e request, for example, yields a lesson on a_e only, running from a prerequisite-sound warm-up through teaching, guided practice and independent practice to an exit ticket. A request for r-controlled vowels names an entire category, so the lesson addresses its distinct sounds, which are ar, or, and er/ir/ur counted together as one. Fitting scope to the teacher's wording in this way is an instruction in the ELA reference of the Claude for Teachers skill `k12-lesson-plan-creation`.